Tomasz, a QA engineer at a games studio, is writing a test for a tool that removes old files. He wants a fixed value in the server's reply that says in so many words that the removal happened.

The response of the Delete file endpoint in the Claude API's Compliance API (`DELETE /v1/compliance/apps/chats/files/{claude_file_id}`) offers one. Its `type` field is a constant string confirming deletion, and both its value and its default are `"claude_file_deleted"`:

```json
"type": "claude_file_deleted"
```

The field is marked optional, so Tomasz's parser should tolerate a reply in which `type` is absent and should compare it with `"claude_file_deleted"` when it is present. He also needs a disposable file for every test run, since the endpoint deletes permanently and offers no undo.